# Remote server replacement on SSH hosts

The remote server on an SSH host is replaced by Claude Desktop at a connection after an app update that includes a new one, and the replacement ends idle Claude Code engines on that host. Claude Desktop 19.28495.1 or later postpones the replacement for up to 30 days while any session on the host has a `/loop`, a background task, or a scheduled job. As a result, a fix in the remote server reaches that host later.